**The `sk-ant-oat01-` prefix**

`sk-ant-oat01-` begins the `access_token` that the Claude API returns when a Workload Identity Federation (WIF) exchange succeeds. In that exchange, an AWS workload posts its identity token, either an STS-issued token or an EKS projected token, to `https://api.anthropic.com/v1/oauth/token`. The same successful response includes `expires_in`, a value measured in seconds.